**Estimating thinking tokens while a response streams**

To see roughly how many tokens Claude's thinking is using during streaming, a TypeScript application can read estimates carried in the thinking block deltas. These are estimated figures, and they come from a beta named thinking-token-count, supported by the Anthropic TypeScript SDK from version 0.98.0 (2026-05-21). Diagnostics for the cache had arrived eight days earlier as the cache diagnostics beta, in version 0.96.0 (2026-05-13).